`anthropic.EnforcedSpendLimitReachedError` is the Python SDK class (latest version) for `enforced_spend_limit_reached`, the code that the Claude Messages API returns with HTTP 429 when the monthly spend cap is reached. Its branch must precede `anthropic.RateLimitError`, which matches 429 in general and would catch the code if placed first. A branch for any other error code likewise goes ahead of broader branches.

```python
client = anthropic.Anthropic()

try:
    client.messages.create(
        model="claude-opus-5-6",
        max_tokens=1024,
        messages=[{"role": "user", "content": "Hello, Claude"}],
    )
except anthropic.EnforcedSpendLimitReachedError as e:
    print("Monthly cap:", e.api_message)
except anthropic.RateLimitError as e:
    print("Any other 429:", e.request_id)
```